**Q: Prior auth. What does Claude do there?**

Prior authorization is the review of a requested procedure against coverage criteria before it is approved. Anthropic's healthcare solutions page describes the problem this way: these reviews take hours of cross-referencing while patients wait. It then names three things that Claude does. Claude flags gaps in the documentation, catches who has been overlooked, and drafts requests. Anthropic describes those drafts as "ready for review," so the output is presented as something to be checked next. Prior authorization is one of four use cases featured on that page.